**Q: If a request has `fallbacks` set and my Claude client also runs the fallback middleware, which one takes priority?**

Neither one. The request doesn't go out at all. The `fallbacks` request parameter and the client-side fallback middleware (the beta SDK feature that retries a refused request on models you list) do the same job, so the SDK doesn't allow both on one request. It raises an error saying that `fallbacks` isn't supported with the middleware, and it does so before sending anything.

Pick one mechanism per request. Either take `fallbacks` out and let the middleware handle retries, or keep `fallbacks` and make the call from a client that has no middleware.